# Telemetry destinations in the beta Claude API

A telemetry destination is an OpenTelemetry destination that an organization registers through the beta Claude API. Its endpoints sit under `/v1/organizations/telemetry_destinations`, and they fall into calls on the collection and calls on one destination.

The collection path accepts two methods. A `POST` registers a new OpenTelemetry destination for the organization. A `GET` lists the organization's destinations, newest first, and the list can optionally be limited to destinations that cover given workspaces.

```
POST /v1/organizations/telemetry_destinations
GET  /v1/organizations/telemetry_destinations
```

A single destination is addressed by its `destination_id`, and three methods work on that path.

```
GET    /v1/organizations/telemetry_destinations/{destination_id}
POST   /v1/organizations/telemetry_destinations/{destination_id}
DELETE /v1/organizations/telemetry_destinations/{destination_id}
```

Retrieval with `GET` shows the destination's configuration, its state and its most recent delivery results. Updates use `POST`, which changes the settings, the state, or the workspaces that the destination covers. Deletion removes the destination together with its workspace list.

One further endpoint exercises a registered destination directly:

```
POST /v1/organizations/telemetry_destinations/{destination_id}/test
```

This call sends a single span named `anthropic.test`, using the headers registered for the destination, and reports how the destination answered. The span is sent once and is not retried. Callers should leave 10 seconds between tests of the same destination, because an earlier request may be answered with status 429.